**Out-of-period adjustments need controller-level approval even when they're tiny, under Anthropic's journal-entry-prep skill. Correct?**

Correct. In the typical approval matrix of the journal-entry-prep skill, which belongs to Anthropic's Finance & Accounting plugin, out-of-period adjustments list "Any amount" as the threshold and "Controller or above" as the approver. Top-side or consolidation entries get the same treatment. Size therefore does not change who approves either type. That differs from non-recurring or manual entries, where the matrix lets the accounting manager approve amounts under $50K. The skill presents the matrix as typical and says an organization should set thresholds based on its own materiality and risk tolerance.